`AWS_REGION` is the environment variable that gives a Claude Platform on AWS SDK client its AWS region.

```bash
export AWS_REGION='us-west-2'
```

The alternative is to pass the region when the client is created. Python calls the option `aws_region`, TypeScript and PHP call it `awsRegion`, and Go uses `AWSRegion`. Java and Rust set it through `.region()`, while C# uses `AwsClientOptions.AwsRegion`. All AWS commercial regions are supported.